Does your OAuth client have a secret? When configuring token refresh for an `mcp_oauth` vault credential in Claude Managed Agents (beta), a public client without one uses `{type: "none"}`. A confidential client supplies `client_secret` and picks a type by how the secret travels: HTTP Basic auth means `type: "client_secret_basic"`, and the request body means `type: "client_secret_post"`. Whichever object applies becomes the value of `token_endpoint_auth` in the credential's `refresh` block.